**Handling `pause_turn` with code execution**

A `stop_reason` of `pause_turn` means the Messages API has paused a long-running turn, which can happen when Claude is running Python with the code execution tool. To resume, send the response's content back as an assistant message, with the same tools, and Claude continues. If the first request passed `tools=TOOLS` with this Python list, the follow-up request passes it as well:

```python
TOOLS = [{"type": "code_execution_20260120", "name": "code_execution"}]
```